Kenji supports developers who reach their models through Vertex. One of them saw a request to run a tool come out garbled, followed by a second attempt. He asks Kenji whether the garbled text is carried into that second attempt, and whether their provider is treated any differently.

A tool call is the model's request to use a tool, and a malformed one is broken output that leads to a retry. Claude Code 2.1.251 improved that retry: the broken output is dropped from the retry context, meaning the material the retry works from.

The improvement includes Bedrock, Vertex, and Foundry. Kenji can answer that on 2.1.251 the malformed output is left out of the retry context, and that Vertex sessions are covered by the change.